**Getting MCP tool calls to run in parallel**

Claude Code can run calls to an MCP tool at the same time as other read-only calls. For a server author, this applies to tools that change nothing and are declared that way in the `tools/list` response. The declaration is the `readOnlyHint` annotation set to `true`, which also marks the tool as safe to call twice. The tool's entry includes these fields:

```json
{
  "annotations": {
    "readOnlyHint": true
  }
}
```